A museum audio-guide company maintains a hand-written filter in its C# and PHP backends. The filter strips Claude's earlier reasoning from turns that are kept after a conversation is summarized, and the team would like to retire it.

After threshold compaction (Messages API beta, header `compact-2026-01-12`), kept thinking blocks fail the prefix check on models with preserved thinking, because a summary has replaced the history they were produced with. The API can drop them instead. Set `prefix_mismatch_behavior` to `"drop_block"` in the thinking block binding settings and send the `thinking-binding-controls-2026-08-01` beta header. C# and Go spell the setting `PrefixMismatchBehavior`, while PHP and Java spell it `prefixMismatchBehavior`.

One exception may keep the filter alive. Claude Sonnet 5.5 and Claude Haiku 5.5 support this only with `thinking: {"type": "adaptive"}`. Under any other thinking setting on those two models, the app must remove the blocks itself.